Yusuf, a financial analyst, has waited several minutes and run his claude.ai import a second time in Claude Desktop on third-party (3P). The wizard shows the same line as before: "The import can't start until a one-time download finishes". He is drafting a ticket to IT and wants it to ask for the right thing.

The message means his computer has no version of the Claude CLI binary that can import a claude.ai export, and the download of one isn't finished. That binary is the helper program behind both imports and conversations. When the message returns after a retry, the job passes to the administrator. Yusuf's ticket should make two requests: follow the troubleshooting titled "Workspace or Claude CLI fails to download", and leave any earlier version of the Claude CLI binary in place.